A workflow run in Claude Managed Agents is the background execution of a script that an agent wrote to start many agents and combine their results. It belongs to dynamic workflows, which are in beta, and on a self-hosted deployment your own server executes it. Each run has states and events, and your client can follow both. That matters for long tasks, because by default a run can last about a day and start 1,000 agents.